**Security wants proof that our workspace automation on Claude Platform on AWS can't call a model. Which IAM actions should its role be limited to?**

Allow these five and nothing else, all on `Resource: "*"`:

- `aws-external-anthropic:CreateWorkspace`
- `aws-external-anthropic:GetWorkspace`
- `aws-external-anthropic:ListWorkspaces`
- `aws-external-anthropic:UpdateWorkspace`
- `aws-external-anthropic:ArchiveWorkspace`

With them, a CI/CD role can create and manage workspaces. None of the five is an inference permission. Model calls are authorized by separate actions, `CreateInference` for `POST /v1/messages` and `CreateBatchInference` for `POST /v1/messages/batches`, and neither appears in the list, which is the point to show your reviewers. Keep the wildcard resource, since `CreateWorkspace` and `ListWorkspaces` operate at the account level.